The certificate authority (CA) of an MCP tunnel in Claude Enterprise signs the server certificate, the credential that identifies your proxy to Anthropic. A CA created by the setup component of the tunnel stack has a lifetime of 5 years. Its upkeep is yours: you replace the CA, and for that you need a new setup token from an Owner (Owner or Primary Owner).